How much plumbing you write for Claude Platform's beta Usage and Cost Analytics API depends on the client. With an Anthropic SDK or the `ant` CLI, the beta header is sent for you and further pages are fetched for you: Ruby code iterates with `auto_paging_each`, PHP code with `pagingEachItem()`. With curl, two things are your job. Square brackets in parameter names call for the `--globoff` flag, and each request, not only the first, has to carry `anthropic-beta: analytics-usage-cost-2026-08-24`.